**I'm an independent researcher with no company behind me. Can I get Red Team Access in Anthropic's Cyber Verification Program, and could a collaborator use it with me?**

Neither is possible. Individuals are eligible only for Defense Access in the Cyber Verification Program (CVP). When an individual holds the grant, that person is the only one who may use the access. Shared sign-ins or sessions are not permitted, and neither are browser extensions or proxy tools that expose the session to others. Of the requirements listed for all access levels, three apply to you as an individual: Incident Reporting (report suspected breaches or misuse within 72 hours, or a security incident within 24 hours), Cooperation (investigate abuse that Anthropic identifies and answer misuse inquiries), and Ongoing Review (Anthropic may request evidence of compliance).